**Messages API streaming compared with Text Completions streaming**

Messages API streaming can deliver a Claude response made of multiple content blocks, the separate pieces that make up a reply, and those blocks can be of varying types. That structure makes a streamed Messages response more complex than a streamed Text Completions response. The comparison comes from a reference answer in the evaluation set of the Claude Cookbook guide on retrieval augmented generation, published July 2, 2024, and reflects the two Claude API formats as described at that time.